Role data for an RBAC (role-based access control) Group can be temporarily unavailable when the Anthropic Terraform provider reads it, and that case needs to be told apart from an empty list of roles. Retrying is the way to separate the two. The signal for the unavailable case is `null` in the `role_ids` attribute, found on each entry in `items` of the `anthropic_rbac_groups` data source.